**Q: I assume Claude Academy's "AI Fluency for Creative Work" starts by getting you to use AI on a project right away. Is that how it works?**

It works the other way around. The central stance of "AI Fluency for Creative Work" is that the starting place is no AI. From there, you use the analytical tools that the course introduces to determine two things: whether to opt in to AI in your creative practice, and how to use it if you do. A writer taking the course would therefore begin from a practice with no AI in it and let analysis of the work settle the question, instead of treating AI use as the baseline.